One rule for a whole server, with exceptions for a few named tools: the beta MCP connector in the Claude Messages API expresses this through two optional objects on the `mcp_toolset` for that Model Context Protocol (MCP) server. The exceptions are written as a map whose keys are tool names and whose values are configuration objects, and that map is `configs`. The rule that those exceptions override, covering all tools in the set, is `default_config`.

```json
{
  "type": "mcp_toolset",
  "mcp_server_name": "google-calendar-mcp",
  "default_config": {
    "enabled": false
  },
  "configs": {
    "list_events": {
      "enabled": true
    }
  }
}
```